The `computer_20251124` tool was rejected by Claude Fable 5.2 and Claude Mythos 5.2 on almost every platform from their November 9, 2026 launch. Requests to either model that included this earlier tool returned a 400 error everywhere except Amazon Bedrock. The behavior was among the changes from Claude Fable 5.1 that could break code, and the fix that Anthropic gave was a move to the computer use toolset.